A veterinary clinic chain runs a visit-summary worker that trades its identity provider's JWT for a Claude API token. The developer filled in two checks and assumed that passing either one was enough. Tokens with the right subject but `"tier": "trial"` keep getting refused.

In Workload Identity Federation (WIF), the federation rule's `match` block decides whether Anthropic accepts a JWT, and the token must satisfy every matcher that is populated. There are four: `subject_prefix` (string), `audience` (string), `claims` (map of string to string) and `condition` (a string holding a Common Expression Language, or CEL, expression).

```json
"match": {
  "subject_prefix": "clinic:summaries",
  "claims": { "tier": "live" }
}
```

This block needs both the subject and `tier` to match. A verified JWT that misses either one gets `401 authentication_error` from `POST /v1/oauth/token`.